**Meeting minutes: budget review for a Claude assistant's eval loop**

*Subject:* funding a hill-climb (repeated rounds of one change plus an eval rerun) whose goal is lower cost per case.

**1. Token basis.** The draft estimate used a guessed average. No results file exists yet, so a small sample run will supply real `usage` fields, summed over its cases; later estimates can use a recent results file. The eval is model-graded, and the draft ignored the judge model's calls. Action: include them.

**2. Prices.** The draft applied first-party Claude rates, but the app runs on Vertex. Action: reprice at that provider's per-token rates. Cached reads are cheaper than base input, and the discount varies by model, so it will be looked up for the model in use.

**3. If the corrected total is too high.** Four ways to reduce it were listed: cut rounds, cut reps (repeated passes over the set), move grading to a cheaper judge, or keep only the discriminating cases. Decision: try the cheaper judge first, then fewer rounds.

**4. Case set.** One attendee suggested skipping long cases in late rounds if spending runs ahead. Declined. Whichever reduction is chosen, the default is an identical set in every round, and it is not quietly cut down to fit the limit.

**5. Screening candidates.** Several proposed savings are new prompt instructions. Before any gets a round, its author multiplies the input tokens it adds per request by the requests per case and sets that against the saving predicted. Candidates that lose this comparison are dropped without a run.